**Text sizes, line heights and fonts for Canopy**

Body text at 14px and weight 400 with a 1.5 line height, page titles at 24px and weight 600, headers set tight at 1.2, and long text relaxed to 1.7: these are the type settings, paired with the following font stacks.

```
Headers: "Space Grotesk", system-ui, sans-serif
Body: "DM Sans", system-ui, sans-serif
Monospace: "JetBrains Mono", "SF Mono", monospace
```

They are specified for Canopy, a JIRA-like project management application, in `prompts/canopy/BUILD_PLAN.md` in the archived repository anthropics/riv2025-long-horizon-coding-agent-demo.